Step 2 of Route A in Binder Gauntlet, Anthropic's binder design skill, prepares the working folder and checks the tools. Route A is Claude Code on a user-controlled GPU machine. The step takes 10 to 20 minutes the first time, mostly spent correcting `TOOLS.md`. The folder is created outside the repository and holds `TOOLS.md`, `target/` and `controls/`. The user then pastes a setup check that asks Claude to list anything missing and continues:

```
Then run nvidia-smi and the smoke test TOOLS.md gives for each tool, one at a time. Show me a short
table of the GPU and each tool (OK, or failed with the first error line), then stop.
```

The guide says to continue only after every listed tool has responded.